**Where a project thread shows up, by state**

A failed thread in a Claude Code project (public beta on Pro, Max, Ultra, Team, and Enterprise plans) is listed under **Waiting on you**, alongside threads needing a reply or approval. One whose pull request is open for review goes under **Ready for review**, and one whose pull request is queued to merge or approved with auto-merge on goes under **Landing**. Running threads appear as **Working**, finished ones with nothing pending as **Idle**, and those marked done as **Resolved**. A thread is the session Claude starts for a task, and these groupings make up the **Threads** tab of the Overview pane.